The clinical-note-extract skill from Anthropic's experimental Claude for Healthcare plugin lists one kind of prerequisite: connectors for whatever code systems the extraction schema names. Examples are ICD-10, HCPCS, NPI Registry, and a terminology server for SNOMED/RxNorm/LOINC. A missing connector does not block extraction. The fields that depend on it stay `unvalidated`, and the completion report names the systems that lacked a connector.